The 1Password connector for Claude Duet draws on logins that the user has already saved in the 1Password password manager. A password is added, updated or edited once, in 1Password, and there is no additional copy to maintain in Claude Duet. On the connector's Claude marketplace listing, this feature is headed "Use logins you've already saved".